Claude Tag's per-channel spend breakdown can double as a per-team cost report if Slack channels are structured for it. Map each channel to exactly one team or department, and give those channels their own scopes. Each channel's spend figure then corresponds to one team, which suits showback or chargeback reporting. Per-channel spend limits gain a second role in this arrangement: they act as team-level budgets. Both the breakdown and the limits are at `claude.ai/admin-settings/usage/claude-tag`.